`evaluated_permission` takes one of three values in Claude Managed Agents: `"allow"`, `"ask"` or `"deny"`. It records how the permission check on a tool call came out. The field sits at the top level of three event types, `agent.tool_use`, `agent.mcp_tool_use` and `agent.custom_tool_use`, and it is there whichever permission policy the tool uses. One exception applies: some `agent.custom_tool_use` events do not include it, so code that reads custom tool events cannot assume that the field exists.